# Decision Guide: Matching a Research Question to a Speeda Tool

The Speeda connector in Claude's marketplace supplies business intelligence to AI apps and tools through named tools. This guide sorts 18 of them by the subject that each name indicates.

**Is the question about a company?** The tools named for one company are `fetch_single_company` and `get_company`, and `bulk_lookup_companies` is the bulk lookup. A report on a company corresponds to `fetch_company_report`.

**Does it ask for KPIs (key performance indicators)?** There are two candidates: `fetch_kpis_by_single_company` for one company and `bulk_lookup_kpis` for a bulk lookup.

**Does it concern a company's issues?** The plural form is `get_company_issues`, and `get_company_issue_by_id` names one issue by its ID.

**Is it about an industry?** From the company side, `get_company_industries` connects a company with industries. On the industry side, the connector has `get_industry`, `get_industry_report` and `get_industry_segments`.

**Is an insight or a single report wanted?** Insights are covered by `fetch_insights` and `fetch_single_insight`, while `fetch_single_report` is named for one report.

**Does it depend on an earnings or disclosure document?** The document type decides the choice among three tools. A financial results briefing matches `get_financial_results_briefing_long_summary`. For a flash earnings report, the tool is `get_flash_earnings_report_content`. An integrated report matches `get_integrated_report_long_summary`.